**I run marketing and keep getting asked how our brand shows up in AI search and whether it brings in any revenue. Is there a Claude partner tool for that?**

AirOps covers both questions. It provides an agentic platform for AI search strategy, content and multichannel execution. Anthropic describes it as helping marketing teams analyze brand performance in AI search and tie the results to pipeline and revenue. AirOps is listed on Claude Marketplace, Anthropic's catalog of partner tools and services, where it was one of the tools for marketing and creative work announced on November 4, 2026.